A front-end developer is writing a reference sheet for the designers on her team, who have begun building pages through Claude. She wants exact tool names so that colleagues can recognize them, especially the names that mention components, elements, styles and pages.

The Webflow plugin for Claude lists 24 tools on its Claude marketplace page, and these ten are among them:

```
data_component_builder
data_component_tool
data_element_builder
data_element_tool
data_whtml_builder
data_style_tool
data_variable_tool
data_fonts_tool
data_pages_tool
data_assets_tool
```

All ten start with `data_`. Three end in `_builder`: `data_component_builder`, `data_element_builder` and `data_whtml_builder`. The other seven end in `_tool`. Components and elements each appear twice, once in each form, so her sheet needs both spellings.